While reviewing an unattended integration, a platform administrator named Henrik asks a pointed question: if the Model Context Protocol (MCP) server tells our service to log in somewhere else, does the service hand its secret to that other place?

The official MCP SDKs address this with issuer pinning in their client credentials providers, the objects that authenticate an automated client under the OAuth Client Credentials extension. The developer names the issuer of the authorization server that provisioned the credentials. The client then refuses to send them to any other authorization server that the MCP server might advertise. The option is `expectedIssuer` in the TypeScript providers (`ClientCredentialsProvider`, `PrivateKeyJwtProvider`) and `issuer` in the Python providers (`ClientCredentialsOAuthProvider`, `PrivateKeyJWTOAuthProvider`). In TypeScript:

```typescript
const provider = new ClientCredentialsProvider({
  clientId: "my-service",
  clientSecret: "s3cr3t",
  expectedIssuer: "https://auth.example.com",
});
```

A real secret belongs in a secrets manager, never in source code.